**Q: I'm new to Claude Managed Agents and want an agent that works on my GitHub repo. What order do the Python calls go in?**

Make two calls with the Python SDK. First, `client.beta.agents.create(...)` defines the agent, declaring the GitHub MCP server and tools without any authentication. Second, `client.beta.sessions.create(...)` starts a session, attaches the vault (which holds the GitHub MCP OAuth credential) and mounts the repository.

```python
import os

agent = client.beta.agents.create(
    name="GitHub Agent",
    model="claude-opus-5-6",
    mcp_servers=[{
        "type": "url",
        "name": "github",
        "url": "https://api.githubcopilot.com/mcp/",
    }],
    tools=[
        {
            "type": "agent_toolset_20260401",
            "default_config": {"enabled": True, "permission_policy": {"type": "auto"}},
        },
        {"type": "mcp_toolset", "mcp_server_name": "github"},
    ],
)

session = client.beta.sessions.create(
    agent=agent.id,
    environment_id=env_id,
    vault_ids=[vault_id],
    resources=[{
        "type": "github_repository",
        "url": "https://github.com/owner/repo",
        "authorization_token": os.environ["GITHUB_TOKEN"],
        "checkout": {"type": "branch", "name": "main"},
    }],
)
```

Here `env_id` identifies your environment, the reusable container template that every session requires.